**OpenID Connect in sign-in with Claude**

OpenID Connect (OIDC) is the protocol behind the beta sign-in with Claude option for MCP connectors. Anthropic acts as the OpenID provider, and the connector developer's authorization server acts as the client. The OIDC sign-in is nested inside the OAuth flow that connects Claude to the developer's server, which produces two requests: Claude's request to the developer's authorization server, and that server's sign-in request to `auth.claude.com`.